Elena wraps a payments provider in an MCP server and generates a fresh random ID each time she forwards an event. Clients complain that they can't spot repeats and that restarts lose their place.

In MCP Events (`io.modelcontextprotocol/events`, a Beta extension to the Model Context Protocol), both problems are solved by using upstream identifiers. For `eventId`, Elena's server should pass along the upstream system's stable event ID, so the same payment always has the same ID and clients can deduplicate within a subscription.

For resumption, the server should encode the upstream position in the cursor. A cursor is a server-defined position in the event stream that is opaque to clients, which store it and send it back when they resubscribe. With the provider's position inside it, Elena's server knows where to continue.